The clinical-trial-protocol skill in Anthropic's anthropics/healthcare repository, which drafts preliminary clinical trial protocols for drugs and devices, supplies two formulas for calculating a participant's compliance with the study intervention, to be used where a calculation is applicable. The general one is (Actual doses taken / Expected doses) × 100%. For continuous dosing, the skill counts days instead: Compliance = (Days with medication taken / Total days in period) × 100%. Both belong in protocol Section 6.5, Study Intervention Compliance.